For step-by-step procedures across Phases 1-5, covering data collection, analysis, chart generation and report creation, the file to open is `references/workflow.md`. Page-by-page templates, table formats and DOCX formatting requirements are kept in `references/report-structure.md`. Good and bad headline examples, tips, common mistakes and the quality checklist sit in `references/best-practices.md`. All three support the earnings-analysis skill in the earnings-reviewer agent plugin of anthropics/financial-services.